Facing his first deposition, a junior associate has forty questions on index cards and no idea what order to put them in. Some draw out helpful facts, some expose contradictions, and some only establish who the witness is.

The deposition-prep skill in Anthropic's litigation-legal plugin (repository anthropics/claude-for-legal) gives him an order by describing a deposition outline as a map: "background → lock in the good facts → confront with the bad ones → box in on the theory."

His cards sort into those four stages. Questions about who the witness is fall under background. The helpful facts get locked in, the bad facts are used for confrontation, and the last stage boxes the witness in on the case theory. The skill builds this map from two inputs, the documents and the case theory.